**Caching a long system prompt with the Claude C# SDK**

*My app sends the same big system prompt to Claude on every call. How do I mark it for prompt caching in C#? And do I need to set a type string somewhere?*

Send the system prompt as a text block and attach a cache marker to that block. In the Anthropic C# SDK the marker is a `CacheControlEphemeral`, assigned to the block's `CacheControl` property. Inside `MessageCreateParams`:

```csharp
System = new List<TextBlockParam> {
    new() {
        Text = longSystemPrompt,
        CacheControl = new CacheControlEphemeral(),
    },
},
```

There's no type string for you to fill in, since `CacheControlEphemeral` sets `Type = "ephemeral"` by itself. Keep the explicit `List<TextBlockParam>`, because an array literal won't convert to the type that `System` accepts.